**`chunk_by_char` in Python**

`chunk_by_char` is a basic Python implementation of character-based chunking with overlap, for preparing documents in a RAG (Retrieval Augmented Generation) pipeline with Claude on Google Cloud's Vertex AI. It slices up to `chunk_size` characters (default 150), appends the slice, then restarts `chunk_overlap` characters (default 20) before the slice's end. Once a slice reaches the end of the text, `start_idx` becomes `len(text)` and the loop stops.

```python
def chunk_by_char(text, chunk_size=150, chunk_overlap=20):
    chunks = []
    start_idx = 0
    while start_idx < len(text):
        end_idx = min(start_idx + chunk_size, len(text))
        chunk_text = text[start_idx:end_idx]
        chunks.append(chunk_text)
        start_idx = (
            end_idx - chunk_overlap if end_idx < len(text) else len(text)
        )
    return chunks
```